Marisol, a freelance translator, installed Claude Desktop from the Microsoft Store on an older laptop. The window flickered on launch and sometimes crashed with a graphics driver error. A forum post suggested starting the app with `--disable-gpu`, but a Microsoft Store install gives her no way to pass command-line flags.

Claude Desktop v2.110.0 (2026-09-15) added a setting for this case. The `chromiumFlags` setting in `claude_desktop_config.json` holds GPU-related switches such as `--disable-gpu`, and the app applies them before graphics start up. That timing lets it work around GPU driver crashes and rendering issues that appear on launch. Marisol can add `--disable-gpu` under `chromiumFlags` in `claude_desktop_config.json` and start the app again. The setting covers Microsoft Store installs, where command-line flags cannot be passed, as well as other installs of v2.110.0.